**What a `file:` URL exposes**

The `file:` scheme gives Claude read access to files on the browser host when such a URL is opened through the SDK browser toolset (beta, Python and TypeScript). Egress rules offer no protection here. Since the SDK never inspects a URL's scheme, the driver you supply to operate the browser must reject `file:`, along with `view-source:`, `data:` and any other scheme it isn't meant to open. For most drivers, `http` and `https` are sufficient.